**A `user` message that no user wrote**

Approval logic that treats any new `user` message as consent can let a risky call through by mistake. Some of those messages come from the application alone: Claude has finished its turn, a slow job completes, and the outcome goes out in a message holding nothing except `tool_result` blocks. If Claude's following response calls a payment or deploy tool, that message gave no permission for it. Such messages arise with async tools on the Claude Messages API, where they carry late results.